# The structure of a cache diagnostics result

Cache diagnostics is a feature of the Claude API, also stable on Claude Models on Google Cloud (Anthropic managed), that explains prompt cache misses. A request names an earlier response through `diagnostics.previous_message_id`, and the API answers in a `diagnostics` field on the response `Message`.

That field takes one of three forms. The first is a bare `null`, which has three possible origins: the request carried no `diagnostics` object, it passed `null` as `previous_message_id` because it was the opening turn, or the two requests did not diverge before the last breakpoint. The second is an object whose `cache_miss_reason` is `null`, indicating an unfinished comparison. The third is an object whose `cache_miss_reason` is populated.

A populated `cache_miss_reason` is a discriminated union, meaning that its `type` field determines which variant it is. The six variants fall into two groups.

| Group | Values of `type` | What the group tells you |
| --- | --- | --- |
| Divergence found | `model_changed`, `system_changed`, `tools_changed`, `messages_changed` | The first point at which the requests differ |
| No comparison | `previous_message_not_found`, `unavailable` | The API produced no comparison |

A result never lists more than one divergence. The API names the earliest, and other differences further along may sit unreported behind it. The named one is therefore the one to repair first.

Each of the four `*_changed` variants also includes an integer, `cache_missed_input_tokens`. It estimates how many input tokens came after the divergence point, and so how much cacheable prefix was lost. The estimate is computed from byte lengths before tokenization. It indicates scale and is not a billing figure; it may disagree with `usage.input_tokens` and occasionally be larger.